**Q: If one listener file is broken, does the email-agent demo fail to load all of them?**

No. In the email-agent demo of Anthropic's claude-agent-sdk-demos repository, the TypeScript `ListenersManager` class loads each listener (a script exporting `config` and `handler`) separately, inside its own try/catch. An error in one file is logged with the file name, and the remaining files still load.

The load is a dynamic import with a timestamp query string appended to the path:

```typescript
try {
  const filePath = join(this.listenersDir, filename);
  const module = await import(`${filePath}?t=${Date.now()}`);
  // register module.config and module.handler
} catch (error) {
  console.error(`Error loading listener ${filename}:`, error);
}
```

When a listener is missing, look in the console for a line beginning "Error loading listener".